**Glossary: conversation-history terms for Claude Fable 5.1 on the Claude API**

**Prefix check.** The test that the API applies to a thinking block sent back in a conversation. Everything ahead of the block must be as it was: system prompt, tool list and all earlier messages. Failure does not always surface as a 400 error, so applications need to handle both results.

**`thinking.block_binding.prefix_mismatch_behavior`.** The setting that decides the fate of a block that fails the prefix check. With `"error"`, the request is rejected with a 400. With `"drop_block"`, the API drops the invalid blocks. The beta header `thinking-binding-controls-2026-08-01` is required for either value.

**Per-turn reminder.** An instruction repeated on every turn. Injecting it into the history and later removing it fails the prefix check and invalidates the prompt cache from the changed point onward.

**Turn-scoped system message.** The right carrier for such reminders: a `role: "system"` entry in `messages` with `clear_at: "next_user_message"`. It is in beta behind the header `mid-conversation-system-clear-at-2026-08-21`. Old copies stay in the array unchanged.

**In-place summarizing.** Swapping older turns for a summary while keeping the turns after them. This also fails the check and invalidates the cache from the edit onward. Server-side compaction or context editing should do the trimming.

**Full client-side compaction.** Replacing the entire history with one summary message and the new user turn, nothing more. No thinking blocks remain to fail, and Claude Fable 5.1 thinks afresh on the compacted conversation.

**Cache read.** Input served from the prompt cache. On Claude Fable 5.1 it costs $0.25 USD per million tokens, or 2.5 percent of that model's input price. The price differs on other models. At this rate early compaction can be the wrong trade between cost and intelligence, so later compaction points deserve a trial.